Every Monday, a communications officer pastes a homemade note into Claude before resuming the quarterly newsletter: keep headlines short, and the team already decided to drop the events column. He would like those points to carry over without the pasting.

In Claude Desktop on Claude for Government, doing the newsletter work inside a project addresses this. A project holds the instructions, links, and folder references he adds, and it is stored on his own device. Each project has a memory, which carries short notes between sessions, such as preferences and decisions. His headline preference and the events-column decision are that kind of note. The memory holds brief notes, while files added to the project stay on local disk, where Claude reads them on demand. Chat conversations in the project can read the project's memory.